**Claude Cowork: folder access**

Claude Cowork sees no files until the user explicitly connects a folder. The first time the user asks it to work with files, a prompt appears for granting that access. More folders can be connected later. In Anthropic's Claude Cowork product guide, granting folder access is listed as an optional step among the things to do when first opening the product.